**Putting an existing Claude Tag gateway into a bundle**

Typing a gateway address that the organization has already registered in Claude Tag's **Federated agent access** normally triggers the connection check once more, doesn't alter the stored check result, and continues to the bundle step. An admin who only wants that gateway in a bundle (the set of connections applied to channels) should not re-enter the address. Find the gateway's row in the **Gateways** table and click **Add to bundle**, or **Add to another bundle** if the gateway already belongs to one.